Law school clinics replace their students every semester, so each new cohort must learn how the clinic works and pick up open cases. In Anthropic's legal-clinic plugin (claude-for-legal repository), transition memos for each case come from `/legal-clinic:semester-handoff`, and teaching the procedures, tools and case-handling norms falls to `/legal-clinic:ramp`. So that the supervising professor knows what students will encounter on arrival, the suggested first step after setup is to try `/ramp` oneself, a suggestion written into the cold-start-interview skill.